**Managing who belongs to a workspace through the Claude API**

An organization that wants to list, create, get, update or delete the members of a workspace has one Claude API operation for each of those five jobs. Together they make up the Workspace Members resource, and their paths all begin with `/v1/organizations/workspaces/{workspace_id}/members`.

```
GET    /v1/organizations/workspaces/{workspace_id}/members
POST   /v1/organizations/workspaces/{workspace_id}/members
GET    /v1/organizations/workspaces/{workspace_id}/members/{user_id}
POST   /v1/organizations/workspaces/{workspace_id}/members/{user_id}
DELETE /v1/organizations/workspaces/{workspace_id}/members/{user_id}
```

In the order shown, the calls are named List Workspace Members, Create Workspace Member, Get Workspace Member, Update Workspace Member and Delete Workspace Member.